`Request timed out` is a Claude Code runtime message that falls into one of two error categories depending on its full text. By default it is treated as a server error. If the message also mentions your internet connection, it counts as a network error instead. Reading the whole message first tells you whether to follow the server error guidance or the network guidance in the Claude Code error reference.